Before a document, an analysis, or a piece of media goes to other people, its author can state explicitly how AI was used to produce it. Anthropic treats this as part of ethical disclosure of AI use, whose audience includes colleagues, customers, and other stakeholders. Instruction in how to make such disclosures is among the things learners receive in Claude Academy.